Reviewing firmware patches for a smart-thermostat product doesn't call for browsing the web. Yusuf's workaround is a line in the prompt asking the agent not to search, but he would rather turn those tools off in configuration, and also attach the team's summary format.

An agent file for `ant apply` (CLI 1.30.0 or later) does both. In `agents/reviewer.md`:

```markdown
---
name: Code reviewer
model: claude-opus-5-6
tools:
  - type: agent_toolset_20260401
    configs:
      - name: web_search
        enabled: false
      - name: web_fetch
        enabled: false
skills:
  - ../skills/pr-summary
---

You review pull requests for correctness, security, and readability.
```

The `agent_toolset_20260401` entry adds the toolset, and each `configs` entry with `enabled: false` switches off one tool by name. Under `skills`, the relative path points at a local skill, a directory with a `SKILL.md` at its root, and `ant apply` fills in the skill's real ID.